Before adding an ad-generation tool to his startup's build scripts, a technical lead fills in the team's list of dependencies and needs to know what terms the tool is released under. The tool is @quickdesign/cli, the command-line interface for QuickDesign that generates images and videos, creates ads and queries a competitor ad library from a terminal. Its README states that the license is MIT, so that is the entry for his list. The package is published on npm as `@quickdesign/cli`, and the code can be cloned and built from its GitHub repository if he wants to inspect it:

```bash
git clone https://github.com/ottasilver/quickdesign-cli
cd quickdesign-cli
npm install
npm run build
```